**Q: Which Pydantic config options does Anthropic's example MCP tool input use?**

Three options appear on `ServiceToolInput`, the example tool input model in the Python MCP server guide of the mcp-builder skill (anthropics/skills repository). They are set through `model_config` with `ConfigDict`:

```python
class ServiceToolInput(BaseModel):
    '''Input model for service tool operation.'''
    model_config = ConfigDict(
        str_strip_whitespace=True,
        validate_assignment=True,
        extra='forbid'
    )
```

The guide's comments explain each one. `str_strip_whitespace=True` automatically strips whitespace from strings, `validate_assignment=True` validates on assignment, and `extra='forbid'` forbids extra fields. The model is then used as the type of the tool function's `params` argument, so inputs are validated by it before the tool processes them.